**Checking Anthropic Java SDK tracing from a terminal**

How can a developer read the spans of Claude API calls while running a Java program locally? Console output does the job, with every OpenTelemetry span (the record of one traced operation) printed there. Three nested pieces produce it: an exporter is created, handed to a span processor, and the processor is added to the tracer provider's builder. Their names are `LoggingSpanExporter`, `SimpleSpanProcessor` and `SdkTracerProvider`.

```java
var tracerProvider = SdkTracerProvider.builder()
    .addSpanProcessor(SimpleSpanProcessor.create(LoggingSpanExporter.create()))
    .build();
```

Register this provider ahead of the first Anthropic Java SDK call you want traced.